# How to start a Claude Managed Agents run and know when it ends

These steps follow the Claude Cookbook's MongoDB Atlas fraud-review example, in Python with `client.beta.sessions`. They assume that a `session` exists and that `PENDING` is a list of transaction IDs.

**1. Note the time.** Capture `run_start` before anything runs. The example's `transaction_decisions` and `audit_events` collections are append-only, so this timestamp later separates this run's rows from older ones.

**2. Open the stream, then send the kickoff.** The first message is a `user.message` event, sent inside the `with` block that holds the stream open.

**3. Iterate.** A custom-tool call appears as `agent.custom_tool_use` with `id`, `name` and `input`. The `session.status_idle` event after it has `stop_reason.type == "requires_action"`, and the session stays paused until you answer.

**4. Exit on a terminal signal.** Break when an idle event gives any other stop reason, such as `end_turn` or `retries_exhausted`, or when `session.status_terminated` arrives. Skip an idle event that has no `stop_reason`.

```python
kickoff = {
    "type": "user.message",
    "content": [
        {"type": "text", "text": "Review these flagged transactions: " + ", ".join(PENDING)}
    ],
}
run_start = datetime.now(UTC)
with client.beta.sessions.events.stream(session_id=session.id) as stream:
    client.beta.sessions.events.send(session_id=session.id, events=[kickoff])
    for ev in stream:
        if ev.type == "session.status_idle":
            stop = getattr(ev, "stop_reason", None)
            if stop is None:
                continue
            if stop.type != "requires_action":
                break
            ...  # answer the waiting tool calls here
        elif ev.type == "session.status_terminated":
            break
```

**5. Read back this run only.** Filter decisions with `{"created_at": {"$gte": run_start}}` and audit events with `{"timestamp": {"$gte": run_start}}`.